**The earnings command in Anthropic's financial-services repository**

Anthropic's GitHub repository anthropics/financial-services bundles skills, slash commands and data connectors into vertical plugins, one set per financial-services field. The equity-research plugin includes an earnings command, defined in `plugins/vertical-plugins/equity-research/commands/earnings.md`. Its job is to analyze a company's quarterly earnings and produce a professional equity research earnings update report. The file's front matter states its purpose and the input it expects:

```
---
description: Analyze quarterly earnings and create an earnings update report
argument-hint: "[company name or ticker] [quarter, e.g. Q3 2024]"
---
```

The command lays out its workflow in four steps, in a fixed order. Claude first gathers information about which company and quarter to cover. It then verifies timeliness, so that the analysis rests on the latest results. In the third step it loads the earnings analysis skill, and in the fourth it delivers the output.

Most of the analytical work sits in the third step. There the command directs Claude to use `skill: "earnings-analysis"` to build the report. Five activities fall under that skill: data collection, beat/miss analysis (measuring results against consensus estimates), key metrics analysis, chart generation and creation of the report itself.

Two items come out at the end. One is a DOCX earnings update of 8-12 pages. The other is a summary that highlights the beat or miss on key metrics, any changes to guidance, and the impact on the investment thesis, rated positive, negative or neutral.

The repository's README notes that its agents draft analyst work product for review by a qualified professional and that nothing in the repository constitutes investment advice.